A per-session override in Claude Managed Agents can swap the agent's model for another or leave it as is, but it cannot remove the model. Fields such as `system` and `skills` accept `null` as an instruction to clear them, and that option is unavailable for `model`. Sending `model: null` inside an `agent_with_overrides` object makes session creation fail with a 400 response whose error is `agent_model_required`.